A Python program can reach the Admin API of a Claude Console organization by naming a saved OAuth login instead of passing an Admin API key:

```python
import anthropic

client = anthropic.Anthropic(profile="admin")
```

Given that `profile` value, the Anthropic SDK loads a refreshable token kept under `~/.config/anthropic/`. The token gets there through a browser login in which you choose the organization, and `admin` is simply the profile name supplied at that time. Only organization admins can create such a token, using this `ant` CLI command:

```bash
ant auth login --profile admin --scope org:admin
```